"I couldn't find a Claude Code environment for your account. Set one up at claude.ai/code and try again." Amara, a data journalist, gets this reply from Claude in a one-to-one Slack direct message (DM). She is puzzled, because the same DM worked yesterday and Claude still answers normally in the newsroom's channels.

In Claude Tag, the Claude agent in Slack, this message usually signals a brief lookup failure rather than a missing environment. It shows up in one-to-one DMs and not in channels because those DMs run on the user's own claude.ai account rather than the organization's setup. Amara doesn't need to build anything new as a first step. She mentions Claude again in the DM, and the retry usually clears the error. If the message keeps coming back, she checks her account's environment at `claude.ai/code`.